The atlasFindings plugin, which works with eSentire Atlas through Claude, comes with 19 tools. Going by their names, these tools deal with tickets, findings, assets, vulnerabilities, missing patches, signal data, organizations and child customers. Examples include `create_ticket`, `list_findings`, `get_asset`, `list_missing_patches` and `verify_child_customer`.